**Q: We already run a traditional RAG pipeline with Claude. What would we gain from ranking document summaries instead?**

The Claude Cookbook guide "Summarization with Claude" (August 7, 2024) calls that approach Summary Indexed Documents: each document is summarized, and a model ranks the summaries against the query. According to the guide, it is a more efficient way of ranking documents for retrieval, using less context than traditional Retrieval-Augmented Generation (RAG) methods. The guide also reports superior performance on specific tasks, where the approach outperforms other RAG methods by consistently ranking the correct document first. That second claim is limited to specific tasks. The advantages apply particularly to large documents and to cases where precise information retrieval is crucial.